Before letting Claude push nightly video exports to S3, Ravi, a media pipeline developer, wonders whether uploads sent in pieces will go through, since his files are large.

With the default client settings they do. When an AWS role is connected through Claude Tag's federated agent access, Agent Proxy signs requests with the role's credentials. It signs the S3 uploads that the AWS CLI and SDKs send by default, including an upload sent in chunks with a checksum trailer.

The exception is an upload whose chunks the client signs one by one. Agent Proxy can't sign that form, and the CLI and SDKs produce it only when payload signing is turned on for the profile. The request then gets HTTP 502, and the reason text reads:

```
chunked signing (<mode>) is not supported through the proxy
```

Ravi can avoid this by checking that the profile in `~/.aws/config` doesn't set `payload_signing_enabled = true`.